A build engineer runs unattended jobs and wonders what happens to a permission question that a plugin tried to approve but was not allowed to. In Claude Code, the sec-default mod can hold an ask, meaning that the ask stands over the answer of a plugin a person installed. A held ask holds whoever answers it: a terminal's dialog, the IDE pane, the desktop app's card, a host, or nobody. It goes on as it would with no plugin loaded, first to auto mode's classifier and then to whoever answers. With nobody there, a plain `-p` run refuses it, as do `dontAsk` and a loop that no prompt can show in. A teammate under a headless leader waits on its leader, which is the engine's own wait.